**Q: So if I turn on the auto permission policy in Claude Managed Agents, every tool call just gets approved and runs, right?**

No, that isn't how it works. Under the auto permission policy, which Anthropic announced on September 10, 2026, the server evaluates each agent tool call or MCP tool call individually, and there are three possible outcomes: it runs the call, it denies the call, or it pauses and waits for your approval. Some calls may never execute, and others will wait until a person responds. According to Anthropic, the result is that Claude Managed Agents keep moving on routine work and pause when the server can't decide.